In the middle of a database outage, Tomás notices that a connection pool setting needs to be raised later, and he does not want that follow-up lost once the fire is out. He also wonders what earlier follow-ups still have his name on them.

The Rootly plugin for Claude, an incident-management plugin in the Claude marketplace, includes `action`, which manages incident action items from the terminal and is meant for capturing follow-ups. It has two subcommands. `list` is the default and shows the user's own open action items. `add` creates a new item on a specific incident, in this shape:

```
add <incident> "<summary>"
```

Tomás would use `add` with the incident and a quoted summary of the pool change, and run `action` with no subcommand, which falls back to `list`, to see what he already owes.